A compliance API key can authenticate a Claude API request by following the word `Bearer` in an `Authorization` header. With the key stored in the shell variable `$ANTHROPIC_COMPLIANCE_API_KEY`, and with `anthropic-version: 2026-10-21` sent alongside it, this command fetches groups:

```bash
curl https://api.anthropic.com/v1/compliance/groups \
    -H 'anthropic-version: 2026-10-21' \
    -H "Authorization: Bearer $ANTHROPIC_COMPLIANCE_API_KEY"
```

The endpoint being called here is List Compliance Groups, `GET /v1/compliance/groups`.